Comparing two prompts by the length of the answers they produce calls for an output token count per request. When the requests are streamed through the Claude API Python SDK, that count lives on the complete message that is available after streaming. The code fetches the message with `stream.get_final_message()` and reads `final_message.usage.output_tokens`.

```python
for prompt in ["Describe Mars", "Describe Mars in one line"]:
    with client.messages.stream(
        model="claude-opus-5-6",
        max_tokens=64000,
        messages=[{"role": "user", "content": prompt}]
    ) as stream:
        final_message = stream.get_final_message()
        print(f"Tokens used: {final_message.usage.output_tokens}")
```